**Worked example: a traced Claude API call inside a Java application span**

Suppose a Java service summarizes issues with the Anthropic Java SDK, and its developers want the Claude API work to appear under their own step in an OpenTelemetry trace. A span is a timed record of one operation, and spans nest. Calling the SDK while one of the service's spans is current yields three levels: the application span holds the SDK span, and the SDK span holds the API span.

The developers also want to label the call with a conversation ID. In this SDK that label goes in the request options of the individual call, using `OpenTelemetryRequestOptions`.

```java
import com.anthropic.core.RequestOptions;
import com.anthropic.core.opentelemetry.OpenTelemetryRequestOptions;

Span span = tracer.spanBuilder("summarize_issues").startSpan();
try (Scope scope = span.makeCurrent()) {
    var message = client.messages().create(params, RequestOptions.builder()
        .openTelemetry(OpenTelemetryRequestOptions.builder().conversationId("conv_42").build())
        .build());
} finally {
    span.end();
}
```

In this code `tracer` is the application's OpenTelemetry tracer, `client` is an Anthropic client, and `params` holds the message request.

Reading from the top, `startSpan()` opens `summarize_issues`, and `makeCurrent()` makes it the active span for the try-with-resources block. The `create` call takes the request options as its second argument, so `conv_42` applies to this call alone. Finally, `span.end()` runs in the `finally` clause, which closes the span whether the request returns or throws.